Calls to Claude Haiku 5.5 go through your inference provider when agent sessions on a self-hosted Claude Managed Agents server are reviewed for risky behavior. Those calls are the reviews carried out by risk detection. The cost falls on your organization, which is billed for the checks that the feature runs.